The cold-start-interview skill in Anthropic's legal-clinic plugin (claude-for-legal repository) caps each turn of its setup interview at 2–3 answerable prompts, and subparts count toward the cap. As the skill puts it, "One question with 5 subparts is 5 questions." Its test is whether the user can answer without scrolling: questions that don't fit on one screen are too many. Claude is told to prefer structured tap-through questions where possible, since those require no scrolling or typing.